Each autumn a farm-management app produces a season report from field notes, and the developer has budgeted for reports of up to 90K tokens. He copied that budget from a sister service running Claude Sonnet 5, but this app runs Claude Haiku 4.5.

The plan does not fit. Claude Haiku 4.5 is Active, with a 200K-token context window and a 64K-token max output, which are the smallest limits among current Claude models. A 90K-token report is over that output ceiling, whereas Claude Sonnet 5 allows 128K. He can split the report into parts below 64K tokens or choose another current model, all of which offer 1M context and 128K output.

Claude Haiku 4.5 has the alias `claude-haiku-4-5`, which is the name to use, and the full ID `claude-haiku-4-5-20251001`. The Python SDK reports its limits:

```python
m = client.models.retrieve("claude-haiku-4-5")
m.max_input_tokens   # context window
m.max_tokens         # max output tokens
```